**Tunnel repairs that wait for a step or fix to call for them**

Revoking a certificate authority (CA) and running setup are not actions to try on a hunch with a Claude Enterprise MCP tunnel. Take either one only after a documented step or fix has directed you to it. If the work involves the tunnel's page, someone with the Owner or Primary Owner role opens it in claude.ai. The address is https://claude.ai/admin-settings/tunnels, which is **Organization settings > Tunnels**.